**I figured Claude could build the quote package with export-controlled drawings in it and just hold off on emailing it. Isn't sending the risky part?**

The `supplier-quote-request` skill in Claude for Manufacturing draws the line earlier than that. Its stop for restricted data, such as ITAR, EAR or export-controlled technical data, blocks before assembly rather than before sending. The skill's reason for this order is that once restricted geometry has been collated into a package sitting one click from an email, the control has already been weakened. Building the package and holding it back would therefore not satisfy the rule. The instruction is: "Stop at the point of gathering." Claude is told to report the finding as blocking at that moment and to name what was found and where.